`onUserShareStatusChanged` is the callback through which the Zoom Video SDK for Windows reports changes to a screen share. The Zoom plugin's screen share subscription guide lists four statuses and advises handling all of them: `ZoomVideoSDKShareStatus_Start` means a new share started, `ZoomVideoSDKShareStatus_Resume` means a paused share resumed, `ZoomVideoSDKShareStatus_Pause` means the share is temporarily paused, and `ZoomVideoSDKShareStatus_Stop` means it ended.

```cpp
switch (status) {
    case ZoomVideoSDKShareStatus_Start:   // New share started
    case ZoomVideoSDKShareStatus_Resume:  // Paused share resumed
    case ZoomVideoSDKShareStatus_Pause:   // Share temporarily paused
    case ZoomVideoSDKShareStatus_Stop:    // Share ended
}
```